Dario, a marketing technologist, has an agent on the Claude API that makes a short video about Python and posts it to social media. The agent has tools such as bash, but it renders a file and moves on without ever checking what it made. Dario has been watching each clip himself.

He can change this through the system prompt. Developers can guide Claude to inspect its environment, meaning to observe the results of its own actions, by writing instructions for it there. This becomes especially important for complex tasks like video generation. Dario might add lines telling Claude to generate timestamped captions with whisper.cpp through the bash tool, to extract screenshots with FFmpeg at regular intervals, and to compare the generated content against the original requirements.